A postdoctoral fellow preparing his first study protocol wonders how many works it should cite, how long the citation list should run, and where the citations will come from. Anthropic's clinical trial protocol skill, in the life-sciences repository on GitHub, sets those terms for Section 11 (References).

Step 4 of the skill tells Claude to generate 30-60 references in 60-150 lines. They are organized by category, with groups such as FDA guidance documents, similar clinical trials and background literature. The material comes from the research data gathered in Step 1, and Step 4 lists `waypoints/01_clinical_research_summary.json` among its required files.

For the fellow, this means the reference list depends on work done earlier in the workflow. To use the skill in Claude Code, he adds the marketplace and installs the plugin:

```bash
/plugin marketplace add anthropics/life-sciences
/plugin install clinical-trial-protocol@life-sciences
```